Dmitri's Model Context Protocol (MCP) server has a tool that reports soil moisture for a vineyard. Growers asked for something they could click, so he tried returning a rendered picture of a chart. It shows up in the conversation, but it is static, and every new view takes another prompt.

He has reached the limit of the traditional pattern. Ordinary MCP tools return text, images, resources or structured data, and the host application displays them as part of the conversation. MCP Apps extend that pattern without replacing it: a tool declares, in its tool description, a reference to an interactive UI, and the host renders that UI in place. For Dmitri, this means keeping the moisture tool and adding the reference, which goes in the `_meta.ui.resourceUri` field and points to a `ui://` resource holding the HTML interface.